A podcast platform generates show notes, chapter titles and summaries with several Claude models. A developer auditing the code wants to know which of those models can have requests handled at different priority levels at all.

On the Claude API this is governed by service tiers, which are legacy and limited to select models. The Messages API supports them for:

- Claude Fable 5 (`claude-fable-5`)
- Claude Opus 4.8 (`claude-opus-4-8`)
- Claude Opus 4.7 (`claude-opus-4-7`)
- Claude Opus 4.6 (`claude-opus-4-6`)
- Claude Opus 4.5 (`claude-opus-4-5-20251101`)
- Claude Sonnet 4.6 (`claude-sonnet-4-6`)
- Claude Haiku 4.5 (`claude-haiku-4-5-20251001`)

He can compare each `model` value in the code with these seven. Being on the list is not enough for Priority Tier, which puts requests ahead of all others. That also takes an existing commitment for a specific model version, and commitments are no longer sold.